**I was about to write a script just to dump one session's events to a file. Overkill?**

For a one-off dump, the Claude Console does it without code. Open the Claude Managed Agents (beta) session in the session viewer and use the transcript. You can filter the events to the ones you care about, then copy them or download them as JSON.

The transcript also helps you decide what to keep. It groups the conversation by model request and includes the thinking, each tool call with its inputs and results, and message text as it streams. Access to the session viewer is restricted to Developers and Admins, so the export has to be done by someone in one of those roles.